During code review of a museum's catalogue tool, a colleague flags one line: it builds a disk path out of whatever name the Claude agent gave its exhibit notes.

The concern is valid. A file in a Claude Managed Agents session (one run of an agent) got its `Filename` from the agent or from whoever uploaded it, so the application did not choose that string. Save each download under its file ID instead, in a directory named for the session. With the Anthropic Go SDK, where `f` is an entry from the beta `client.Beta.Files.ListAutoPaging` listing and `data` holds its downloaded bytes:

```go
outDir := filepath.Join("session_files", session.ID)
if err := os.MkdirAll(outDir, 0o755); err != nil {
    panic(err)
}
if err := os.WriteFile(filepath.Join(outDir, f.ID), data, 0o644); err != nil {
    panic(err)
}
fmt.Printf("%s %q\n", f.ID, f.Filename)
```

`f.Filename` is still available for printing beside the ID, but `f.ID` decides the path.